Before handing a repository to agents, the lead developer of a 3D furniture configurator reviews how the project uses Git. Large model files are stored with Git LFS, contributors clone over SSH, each release gets a tag, and stale branches are removed every month.

All four habits run into limits in self-hosted Claude Managed Agents. Agents can't use SSH or Git LFS, they can't push tags, and they can't delete branches. A repository is attached with its HTTPS URL and an access token through a `github_repository` resource, so the SSH address isn't the one to supply. Agents can still read code and push to the branches allowed in `git.allowed_push_refs`. Release tagging, branch cleanup and Git LFS operations have to happen outside the agent. The lead should also check the repository against the Git settings and limits for the self-hosted server.